**Q: As a skill author for Anthropic's small-business plugin, how do I tell an owner their ledger can't do something without sounding like I'm ranking vendors?**

State the limit as a capability rather than a judgment. The plugin's connector-neutrality rule asks for one line saying what the connector cannot do and what the skill does instead, with no comparison to another vendor. Its model sentence is "This connector has no bill-write path, so the entries are exported for keying in." By contrast, "Xero is read-only here, better if QuickBooks is mid-migration" is a ranking. The real limits it cites are that MYOB holds no cash balance, a read-only ledger cannot post a journal, and Zoho Books holds no bill object, no bank feed and no report endpoints.